A fintech developer's summaries are only a paragraph long, so he set a small output ceiling on his Claude API requests. On harder filings, some requests now end with no summary at all.

His requests have thinking on, meaning the model writes reasoning before and between its answers and tool calls. Whenever thinking is on, the `max_tokens` cap covers thinking and tool calls as well as text. A low cap can be used up by reasoning and end the request before any answer is written.

Two changes fix this. He should set `max_tokens` high enough that real answers don't reach it, sizing it for all output and not just the visible paragraph. He should also handle `stop_reason: "max_tokens"` the way he would handle an error. With the Python `anthropic` package:

```python
if message.stop_reason == "max_tokens":
    raise RuntimeError("Output cap reached")
```